Consistent brand voice across thousands of SKUs (individual product items), faster description writing, quicker time-to-market for new launches, and creative staff moved from repetitive catalog work to strategic campaigns are the gains Anthropic claims for AI-written retail content. Three features support confidence in such a pilot: low-stakes categories can come before hero products or brand campaigns, A/B tests can compare quality with human baselines, and nothing goes live without approval. They describe the content generation and marketing optimization pilot in Anthropic's Enterprise AI Transformation Guide for Retail.